The research group at a biotech startup asks Daniel, the Organization Owner of its Claude Team plan, to "turn on the science tools for everyone." He assumes one switch will put them on each colleague's computer.

Setup of the ToolUniverse integration, a desktop extension that gives Claude 600+ scientific tools, is split between two roles on Team and Enterprise plans. The Organization Owner's job is to make the extension available to the organization, which happens under Admin settings > Connectors on the "Desktop" tab. With the Desktop Extension Allowlist on, Daniel adds ToolUniverse there; with it off, users can already reach the extension directory. Installation is each person's own job: every researcher downloads the Claude Desktop App, opens Settings > Extensions, clicks "Browse extensions", chooses "ToolUniverse" and clicks "Install".